The `state` value in the OAuth flow of the Linear × Claude Managed Agents bridge is single-use and expires after 10 minutes. Its job is to make a callback succeed only if this server started the flow. Pending states are forgotten when the server restarts. The quickstart's setup guide in anthropics/claude-quickstarts says that if you see "Unknown or expired state", you should start again at `/oauth/authorize`.